**Deepline in the Claude marketplace**

Deepline is a plugin listed in the Claude marketplace for go-to-market (GTM) work. Its listing names four jobs: finding prospects, enriching work contacts, automating GTM workflows, and tracking account signals. An account signal is a development at a company, and the listing gives hiring, funding and company news as examples.

The plugin's functions are packaged as named skills. Those listed include:

- `account-signals`
- `build-tam`
- `build-view`
- `clay-to-deepline`
- `deepline-ads-audiences`
- `deepline-analytics`

One of them, `clay-to-deepline`, deals with work that already exists somewhere else. It migrates a customer's tables and workflows to Deepline, and it accepts four kinds of starting material: a CSV, a shared template, screenshots, or pasted column settings. The skill drafts Plays, which is Deepline's name for the things it runs to return results, and it identifies missing logic before running anything.

Two cautions accompany the listing. The first concerns commercial interest: plan comparisons may promote Deepline's paid plans. The second concerns outreach: the unsubscribe rules of the user's own sending platform apply. A person who finds prospects with Deepline and then contacts them remains subject to the unsubscribe rules of whichever platform sends the messages.